A device-management specialist at a game studio is enabling the settings fingerprint that Claude Code reports, and she wants to decide which server gets it. Her developers reach the model through a company gateway at a custom address.

The fingerprint is the `x-claude-code-managed-settings-checksum` header, a `sha256:` hash of the managed settings a session loaded, available in Claude Code v2.1.327 or later. To control which host receives it when a custom base URL is in use, she sets the URL and the hint-header switch together, in one managed settings file or one MDM profile. In `managed-settings.json` that looks like this:

```json
{
  "env": {
    "ANTHROPIC_BASE_URL": "https://llm-gateway.example.com",
    "CLAUDE_CODE_GATEWAY_HINT_HEADERS": "1"
  }
}
```

The hash should be treated as sensitive. It helps find machines with outdated settings but isn't meant to serve as a security control.